Claude.ai and Claude Code are the best surface for three kinds of skill use, according to Anthropic's "The Complete Guide to Building Skills for Claude." The first is end users interacting with skills directly. The second is manual testing and iteration during development, and the third is individual, ad-hoc workflows. The guide makes this recommendation in a table comparing those products with the API.